Anthropic Support, reachable at https://support.claude.com/en/articles/9015913-how-to-get-support, answers questions about the Claude models you call through Claude Models on Google Cloud (Anthropic managed). That offering gives a Google Cloud project access to the Claude API, which Anthropic runs. The team's remit is Claude itself, which includes the models along with API errors and rate limits. Matters involving your Google Cloud account, access, or billing belong to Google Cloud Support instead.